A prompt passed on the Claude Code command line gets the same invisible-character cleanup as one entered in the input box. Take this launch command:

```bash
claude "fix the login bug"
```

If the argument holds invisible Unicode characters, such as zero-width spaces, Claude Code removes them, shows a notice, and sends the cleaned prompt. One exception applies: when the cleaned prompt would begin with `/`, Claude Code puts it in the input box for you to review and send yourself.